**Q: I'm new to this, and I'm a bit nervous that my Zoom iOS integration will fall out of step when the SDK gets updated. Does the Zoom plugin for Claude say what kinds of changes I should keep an eye on?**

Yes. The partner-built Zoom plugin in anthropics/knowledge-work-plugins has an iOS Reference Map for the Zoom Meeting SDK, and it names two items under the heading "Drift Signals to Watch". One is new AI Companion and smart summary handlers. The other is category-level method movement between releases. For context on that second signal, the map lists `MobileRTCMeetingService` category extensions among the SDK's notable API surface areas, and AI companion interfaces appear on that list as well. The map gives the API reference address as https://marketplacefront.zoom.us/sdk/meeting/ios/annotated.html.